A greeting-card verse writer on Claude is tested on occasions, with two attempts each. The developer pooled every attempt's score per prompt version and subtracted the totals, although the new prompt never ran on "retirement".

A `PairedDelta` in the hillclimb state schema v2, the format of `state.json`, works case by case. For each case, it subtracts the reference's mean across reps (repeated attempts) from the variant's mean across reps. On "birthday", the variant scores 8 and 6 and the baseline scores 5 and 5, giving 7 minus 5, or 2. On "sympathy", both average 6, giving 0. The `mean` is the average of those differences, 1, and the confidence interval `ci_lo` to `ci_hi` is computed over them too. Only cases present in both variants are included, so "retirement" is excluded and `n` is 2.